# Reviewer's Checklist: Policy Language Drafted by policy-monitor

The policy-monitor skill in the privacy-legal plugin (GitHub repository anthropics/claude-for-legal) drafts suggested wording for a privacy policy that has drifted from practice. It does not change the policy; a human reviews and approves each change. The skill sets quality standards for its drafts, and a reviewer can hold each draft against them.

- **Does it sound like the existing policy?** Suggested language should match the policy's voice and style. The skill tells Claude to read the actual policy document before drafting, not just the summary in the plugin's CLAUDE.md configuration file.
- **Is the detail at the right level?** Wording should be specific enough to mean something, yet not so specific that routine changes break it. The skill observes that "service providers who assist us in operating our business" ages better than naming every vendor.
- **Can the team keep the promise?** Drafts should avoid commitments the team cannot honor. The skill's example is not to write "we will never share location data" if the architecture has that data flowing to an analytics vendor.
- **Is one sentence enough?** A draft should flag cases where a broader change of policy position might be needed rather than just an added sentence.
- **Does it say where the text goes?** Claude is always to name the policy section for the new language. If no suitable section exists, it is to say so and suggest creating one.
- **Is a conflict resolved in a stated direction?** When a proposed practice checked in direct query mode conflicts with the policy, the output states which one needs to change and why. Usually the practice adjusts to match the policy, or the policy is updated to a defensible new position.